**Q: Since `client-comms/` has a folder for each case, can't we keep the drafts and the attorney's private notes there as well, so everything's together?**

No. In Anthropic's Claude for Law School Clinics plugin (`legal-clinic`, in anthropics/claude-for-legal), the `client-comms/` folder is for logs of client contact, and three kinds of material are kept out of it. Substantive case analysis belongs in the intake, memo and status files. Drafts of documents are stored in separate case folders. Privileged attorney-only notes stay in whatever system the clinic uses for its internal case notes. The per-case folder under `client-comms/` holds the running `log.md` of contacts with the client, and those other materials each have their own home.